**What sort of questions is Claude supposed to ask me when it helps design a new skill with the plugin-dev toolkit? I'm a little worried I'll get a giant questionnaire.**

The skill-development skill in the plugin-dev plugin for Claude Code advises against that. It tells Claude to avoid asking too many questions in a single message so that users are not overwhelmed, to begin with the most important questions, and to follow up as needed.

Its sample questions, written for an image-editor skill, cover what functionality the skill should support and how it would be used. One reads "Can you give some examples of how this skill would be used?" Another targets the wording that should activate the skill: "What would a user say that should trigger this skill?"